Getting ready for a client review meeting can mean summarizing portfolio performance, analyzing allocation, and drafting talking points and action items. The Meeting Prep Agent plugin in the Claude marketplace includes a component for this work, which its listing says gathers account data and puts it into a format that is concise and ready for the meeting. Within the plugin, the component goes by the name client-review.